`group_by[]` breaks results out by dimension on `GET /v1/organizations/analytics/skills`, the Claude API's beta Get Skill Usage endpoint (Claude Enterprise, `read:analytics` scope). The supported values are `product` (per product surface), `rbac_group_id` (per RBAC group) and `user_id` (per member), with at most 100 entries. An unsupported dimension returns 400. Grouped rows include the requested dimension values as additional fields, and they paginate through `next_page` like ungrouped responses.

```http
GET /v1/organizations/analytics/skills?group_by[]=user_id
```